**Two back-to-back Messages API calls list the same `skill_id`. Does that put them in the same container?**

It doesn't. Agent Skills run in the code execution container, and that environment is isolated: a request to the Claude Messages API gets a fresh container unless it specifies the ID of an existing one. The Skills list in the `container` parameter says which Skills to load, and repeating the same `skill_id` does not select an earlier container. Your second call therefore starts in a new environment. To have a later request run in a container that already exists, specify that existing container ID in the request.